The token-profile query of Claude Platform's Usage and Cost Analytics API combines one endpoint with five parameters:

```
GET /v1/organizations/analytics/usage
  group_by[]=model
  time_bucket_width=1d
  starting_at=<a UTC midnight>
  ending_at=<a UTC midnight>
  limit=1000
```

`group_by[]=model` separates the token counts by model, and `time_bucket_width=1d` divides them into one-day buckets. Both ends of the range sit on UTC midnights. The result shows where a Claude API workload's tokens go, which is the starting point for cost work.